**What origin value should my verifier expect on Access Transparency checkpoints?**

Expect your organization's fixed origin string. The origin is the name of a log, and every checkpoint states it. Anthropic keeps one Access Transparency transparency log (beta) per organization, named with this pattern:

```
axt.anthropic.com/<your organization UUID>
```

The origin never changes for the life of the organization, so you can set it once in your verifier's configuration. Take the UUID from the Organization page in the Claude Console (`platform.claude.com/settings/organization`) and build the string yourself rather than reading it from an API response, since the value identifies a checkpoint as yours and must not come from the API being verified. With several enrolled organizations, each has its own log and its own origin.